**Avoiding timeouts and managing big datasets with MCP**

Timeouts on large data operations are prevented by response streaming, and large datasets are handled efficiently through three supported techniques: pagination, filtering, and partial responses. Anthropic, in an article from October 31, 2025, attributed these capabilities to the Model Context Protocol (MCP), the open-source standard that connects Claude and other AI applications to external tools and data.